# Design note: per-developer reporting from Claude Code OpenTelemetry data

A team wants to group Claude Code terminal activity by developer, using the collector set in the Enterprise Admin Console. Its computers have managed settings that name the organization. Two things shape the report: which attribute identifies a person, and which sessions appear at all.

**Grouping key.** All records include `process.owner`, which is the user name on the computer. Records also include `enduser.id` unless **End-user attribution** is off. That value comes from the developer's sign-in to the gateway, the identity provider, or Microsoft Entra ID, and falls back to their account's email address. A report keyed on `enduser.id` depends on leaving attribution on.

**Sessions that are absent.** A session that doesn't use the organization's console connection, and can use a claude.ai login or `CLAUDE_CODE_OAUTH_TOKEN` for model requests, exports neither to the organization's collector nor to one that the computer's managed settings name. Claude Code 2.1.331 to 2.1.333 behaved differently and sent such sessions to the organization's collector.

**Sessions outside the connection that do export.** A cloud provider that the developer set up, or a saved Claude Console key, still sends to the collector. Sessions with `ANTHROPIC_API_KEY`, `ANTHROPIC_AUTH_TOKEN`, or `apiKeyHelper` depend on the managed key: under `allowedAdminConsoleOrgUUIDs` they send, and under `forceLoginOrgUUID` they don't start.

**A silent gap.** Sessions outside the connection have no token that Claude Code can reuse for the collector. A collector that requires a token refuses their data, yet the **Telemetry** row in `/status` keeps showing `configured to send to`. The team therefore verifies arrival at the collector itself before treating the report as complete.